# Troubleshooting: 400 responses from Get Connector Usage

**Applies to:** the Claude API's beta endpoint `GET /v1/organizations/analytics/connectors`, used by Claude Enterprise organizations with a `read:analytics` API key.

**An unsupported filter dimension.** `filter[]` entries have the form `dimension:value`, and only `connector_name`, `product`, `rbac_group_id` and `user_id` are recognized. Any other dimension returns 400. A request can hold at most 100 entries. While checking filters, confirm `product` values too: they are `chat_cowork_unified`, `chat`, `claude_code`, `cowork` and `office_agent`, and `chat_cowork_unified` is accepted only where Chat and Cowork unified is available.

**An unsupported grouping.** `group_by[]`, which breaks usage out by a dimension, has a shorter list: `product`, `rbac_group_id` and `user_id`, again up to 100 entries. `connector_name` is valid as a filter but is not on the grouping list, and an unsupported grouping dimension returns 400.

**An unknown sort field.** `order_by` takes `connector_name`, `distinct_user_count`, `read_call_count`, `unclassified_call_count` or `write_call_count`, and rejects other values with 400.

**A call-count sort that reaches back too far.** Sorting by `read_call_count`, `write_call_count` or `unclassified_call_count` fails if any requested day is before 2026-05-29.

**A name sort on grouped or scoped results.** This request fails:

```
GET /v1/organizations/analytics/connectors?date=2026-06-10&group_by[]=product&order_by=connector_name
```

Although `connector_name` is the default sort, sending it explicitly returns 400 when the request has `group_by[]` or a filter on `product`, `rbac_group_id` or `user_id`. Sending `order` with no `order_by` fails under the same conditions. Naming a metric avoids that rule:

```
GET /v1/organizations/analytics/connectors?date=2026-06-10&group_by[]=product&order_by=distinct_user_count
```